Excel, Word and PDF versions of a portfolio review are made only at the advisor's request. The choices depend on the run: Excel for the draft plan and/or Word/PDF for the rationale memo, or Word/PDF for the drift analysis when the pass was analysis-only and produced no plan or memo. Where it is really unclear whether an export should span just this review or the whole session, Claude is to ask a single time before generating it. These export rules end the portfolio-rebalance-review skill in Anthropic's Claude for Financial Advisors plugin.